An auction house's cataloguing app has Claude build a price-history chart for each lot. To fetch the image, the developer scrapes a file path out of the printed output, which turns out to be useless for downloading.

The handle is in a different field. When Claude runs a shell command with the code execution tool, the `bash_code_execution_result` includes `stdout` (output from successful execution), `stderr` (error messages on failure), `return_code` (0 for success) and `content`. That last field lists one entry per file the command left in `$OUTPUT_DIR`, each with a `file_id` for retrieval through the Files API.

Files written elsewhere stay in the container and aren't returned. Claude doesn't receive the `content` list, so prompt it to copy the file and list the directory in the same command:

```bash
python /tmp/chart.py && cp /tmp/lot_42.png "$OUTPUT_DIR/" && ls "$OUTPUT_DIR"
```